**Q: My Claude Code slash command has picked up several subcommands and people keep forgetting them. Is there a suggested way to let them ask the command itself for help?**

Give it a built-in help subcommand. The `documentation-patterns.md` reference in the command-development skill, part of the plugin-dev plugin in Anthropic's claude-plugins-official GitHub repository, recommends this for complex commands. Its template checks the first argument, `$1`, against three spellings: `help`, `--help` and `-h`. On a match it prints the help text and exits, so regular command processing is never reached. Shortened, the template reads:

```markdown
if [ "$1" = "help" ] || [ "$1" = "--help" ] || [ "$1" = "-h" ]; then
  **Command Help**

  USAGE:
    /command [subcommand] [args]

  Exit.
fi

[Regular command processing...]
```